**Helm question. Every mail option for self-hosted Claude Managed Agents has a `CMA_MAIL__` variable, so should I load them all into the Kubernetes Secret?**

Only the password belongs there. On Kubernetes and on Docker Compose, each email setting goes in the server's settings file, except `mail.password`. That one is environment-only: supply it as `CMA_MAIL__PASSWORD`, which on Kubernetes means the `cma-server-keys` Secret (or the name in `server.secretName`, if set) and on Docker Compose means `.env`.

Put the rest under `config` in your existing `server` block:

```yaml
server:
  config:
    mail:
      host: smtp.example.com
      from: cma-server@example.com
      recipients:
        - alerts@example.com
      username: mailer
```

Don't add a second `server` block. Helm keeps only the last of two blocks with the same name, and it shows no error.